Private-equity firms get two Claude Managed Agent templates in Anthropic's `anthropics/financial-services` repository. Ingesting general partner (GP) packages, running valuation and staging limited partner (LP) reporting follows the steering event `Review portco valuations for fund <X> as of <date>`; the workers are package-reader, valuation-runner and publisher, the sole holder of `Write`, and the template is `valuation-reviewer`. Auditing LP statements before they are distributed follows `Tie out statement batch <id> against <fund> NAV pack`; the workers are statement-reader, reconciler and flagger, again the sole holder of `Write`, and the template is `statement-auditor`.